# Design note: capacity and duplicates in a bulk invite job for the Claude API

This job reads a list of new colleagues and calls `POST /v1/organizations/invites` once per email address. Two capacity rules and two duplicate rules shape its design.

**Seats.** Some plans draw members from a finite pool of purchased seats. On those plans each invite automatically consumes a seat from the lowest tier with availability. The request has no seat-tier parameter, so the job's input has no tier column. The endpoint does not purchase a seat when none is free, and the request fails with a 400 error instead. The job reports that failure to its operator.

**Member limit.** Anthropic sets a member limit for the organization, and reaching it produces the 400 error code `org_member_limit_exceeded`. Pending invites count toward the limit, so an estimate of the remaining room has to add them to the current members. The job stops at this error, since later addresses face the same limit.

**Invite state.** The job stores the `status` of each returned `OrganizationInvite`. Its column allows exactly four values: `accepted`, `deleted`, `expired` and `pending`.

**Reruns.** A second run over the same list meets addresses that were handled before. A person who has joined yields 400 `already_member`, with a message that names the user. An address whose invite is still pending yields 400 `invite_already_exists`, with a message that names the invite. The job logs either message, marks the row as skipped and moves to the next address.